**Local and cloud recording events compared in the Zoom Meeting SDK**

The Zoom plugin's Meeting SDK guide for Windows, published in the anthropics/knowledge-work-plugins repository, names three kinds of recording and separates them by where the output goes.

| Kind | What it produces |
|---|---|
| Local recording | MP4 files saved to the local disk |
| Cloud recording | A recording saved to Zoom's cloud storage |
| Raw recording | Direct access to raw frames |

Local and cloud recording report their events through one listener interface, `IMeetingRecordingCtrlEvent`, but they use different callbacks on it.

Status changes for a local recording arrive at `onRecordingStatus(RecordingStatus status)`. The values handled in the guide's example are `Recording_Start`, `Recording_Stop`, `Recording_Pause`, `Recording_Connecting` and `Recording_DiskFull`. A cloud recording's status changes go to a separate method, `onCloudRecordingStatus(RecordingStatus status)`, which takes the same parameter type.

Running out of space shows up differently on each side. For a local recording, `Recording_DiskFull` is a status value meaning the recording stopped because the disk is full. For the cloud, a dedicated callback, `onCloudRecordingStorageFull(time_t gracePeriodDate)`, warns that cloud storage is full.

Cloud recording also has its own pair of request callbacks. The response to a cloud recording permission request is delivered to `onRequestCloudRecordingResponse(RequestStartCloudRecordingStatus)`. On the receiving end, a host who gets a cloud recording request is notified through `onStartCloudRecordingRequested(IRequestStartCloudRecordingHandler*)`. In the example listener, these two methods only print a message to standard output.